# Where batch processing with Claude is available

Developers working on the Claude API, on Claude Platform on AWS, or on Claude Models on Google Cloud (Anthropic managed) can all submit Messages requests in bulk for asynchronous processing. Model choice is open among current options, because every active Claude model supports batching. The feature that provides this is the Message Batches API, which is stable on each of those three platforms.